Task budgets (Claude API beta, header `task-budgets-2026-03-13`) carry through server-side compaction within an agentic turn. Whatever the turn consumed before the compaction still counts against its advisory token budget. Tokens from before the turn are excluded, even when a compaction at the start of the turn summarizes them. Today that exclusion is limited to the budget carried across a server-side compaction, and the history of earlier turns is still counted for as long as it remains in the context.